The `zoom-meeting-sdk-android` skill, part of the partner-built Zoom plugin for Claude in `anthropics/knowledge-work-plugins`, lists four areas of coverage for Android apps that embed Zoom meetings: default and custom UI, PKCE plus SDK authentication, the flows for joining and starting a meeting, and Meeting SDK API integration. Its description field states this scope:

```yaml
description: |
  Zoom Meeting SDK for Android native apps. Use when embedding Zoom meetings in Android with
  default/custom UI, PKCE + SDK auth, join/start flows, and Meeting SDK API integration.
```